A chart at an e-sports organizer labels each finished plugin scan as a pass and links it to a version page. Some "passes" turn out to be blocked versions, and the links lead nowhere.

Both bugs come from misreading `claude_plugin_security_scan_completed` on the Claude Enterprise Compliance API Activity Feed. The event is emitted when a content scan ends with `status: completed`, regardless of its `assessment`, so it signals that the scan ran to the end and says nothing by its presence about the verdict. A scan that ends `errored` produces no event at all, which leaves those scans off the chart.

As for the links, the event's `plugin_version` is not a version ID, and no field of a plugin version in the Plugins API corresponds to it. To see the scan state of a given version, read that version's `content_scan` through the API.